**Branching on project kind without parsing IDs**

Matching on `chan_` or `claude_proj_` looks like an easy way to sort claude.ai projects, and it is the wrong one. The prefixes do differ, with `chan_` for the new projects experience and `claude_proj_` for classic, chat-bundling projects, yet the Claude Enterprise Compliance API expects callers to keep IDs opaque. Pass either form unchanged to its chat, file, and project endpoints that read a project by ID. To learn which kind came back, check for `true` (new experience) or `false` (classic) in `is_coordinated`.